A team lead who wants to understand why multiplayer AI is worth adopting, and how to prepare colleagues for it, has a dedicated course on Claude Academy. The subject is the step from single-player AI, where AI assists a person with tasks, to multiplayer AI, where people and agents form a human-agent team. Both the benefits of that step and the preparation it takes are covered in the course titled "Building Effective Human Agent Teams (Beta)".